# Decision Guide: Handling Conditions in the S&P Global IB/M&A Tear Sheet

The Investment Banking / M&A reference of the tear-sheet skill, part of S&P Global's plugin in the GitHub repository anthropics/financial-services, tells Claude how the profile changes with the company and the data available.

**Is the company public or private?** Every header carries the company name, HQ location, year founded, approximate headcount, enterprise value and ownership type (Public, PE-backed with the private equity sponsor named, Family or Other). A public company also shows ticker, exchange and market cap. For a private one, Claude drops ticker and exchange, gives the latest known valuation and notes "Private Company" prominently.

**Did segment data come back?** If so, the Revenue & Segment Breakdown is a table with segment, revenue ($M), % of total and year-over-year growth. If not, 2-3 sentences describing the revenue mix take its place. In the skill's words, "A blank table looks broken — a qualitative description still conveys useful information."

**Is an S&P credit rating available?** The compact Capital Structure sub-table under the financial summary lists total debt, cash and equivalents, net debt, net debt / EBITDA and the S&P credit rating, using balance sheet data already retrieved. When there is no rating, that row is left out. The skill calls the sub-table standard in a banker's profile, since debt, leverage and rating show a buyer the financing picture.

**How should comparable deals be searched for?** This part is included only where data permits. Claude uses the specific industry found in the profile query, such as "cloud observability software M&A transactions" instead of "technology M&A". Results are appended to `/tmp/tear-sheet/ma-activity.csv` with `type=precedent`, which separates them from the company's own deals.